**Tearing down a test setup in Managed Agents**

After an experiment with Claude Managed Agents (beta), a developer may want to remove everything it created. Five resource types offer a choice between deleting and archiving: environments, sessions, vaults, credentials and memory stores. Agents and session threads give no such choice, as the SDK has no delete call for them. For an agent the remaining step cannot be undone, and it leaves the agent read-only and unavailable to new sessions. That step is `archive`.

```python
# Python (TypeScript method names match)
client.beta.environments.delete
client.beta.sessions.delete
client.beta.agents.archive
```